**Comparison: `user.tool_confirmation` and `user.custom_tool_result` in Claude Managed Agents**

Two client events in Claude Managed Agents (beta header `anthropic-beta: managed-agents-2026-04-01`) respond to an agent's tool call. One grants or refuses permission, and the other delivers output.

| | `user.tool_confirmation` | `user.custom_tool_result` |
|---|---|---|
| Question answered | May this call proceed? | What did the tool return? |
| Sent when | A tool-use event shows `"evaluated_permission": "ask"` | The agent called a custom tool, the call is allowed, and the client has run it |
| ID field | `tool_use_id` | `custom_tool_use_id` |
| Payload | `result`: `allow` or `deny` | `content`: an array of blocks |

A confirmation can apply to `agent.tool_use`, `agent.mcp_tool_use` or `agent.custom_tool_use`. Any of these with `ask` is on hold until the client answers, and `tool_use_id` holds that event's `id`. A person or the developer's own rule decides the answer. With nobody watching the run, the answer is `deny`.

```json
{ "type": "user.tool_confirmation", "tool_use_id": "sevt_abc123", "result": "allow" }
```

A result event belongs to custom tools, which are executed by the developer's code.

```json
{
  "type": "user.custom_tool_result",
  "custom_tool_use_id": "sevt_abc123",
  "content": [{ "type": "text", "text": "No linting errors found." }]
}
```

The two events meet when a custom tool call is paused. Approving an `agent.custom_tool_use` event that shows `ask` takes both replies: the confirmation with `allow`, and the result after the client has run the tool. Neither replaces the other, since `allow` does not execute anything for a custom tool. Each event is wrapped in `{"events": [...]}` and POSTed to `https://api.anthropic.com/v1/sessions/$SESSION_ID/events`.